**Q: How does an MCP client ask a server for a resource?**

It sends a request that names the resource's URI. In the Model Context Protocol (MCP), every resource, meaning a read-only piece of data the server exposes, is reached through a URI, which is essentially an address. When the client needs the data, it sends a `ReadResourceRequest` containing the specific URI it wants. The server then responds with the requested information.

As an example, suppose a server exposes its list of documents at `docs://documents`. A client that wants that list sends a `ReadResourceRequest` with the URI `docs://documents`, and the server replies with the document list.